A translation agency merged its two glossary servers into one and removed the old entry, yet after redeploying, the old address is still configured. Its upgrade command reuses the previous release's settings and names no chart version.

Both habits cause trouble with the Anthropic Helm chart for MCP tunnels on Claude Platform (research preview). With `--reuse-values`, Helm deep-merges settings and can silently keep a route that was deleted from `gateway.config.routes`. Without `--version`, an upgrade may pull a newer chart that nobody planned for.

Keep one complete `values.yaml` and apply routine changes, such as routes, replica count or NetworkPolicy, like this:

```bash
helm upgrade mcp-tunnel \
  oci://us-docker.pkg.dev/anthropic-public-registry/charts/mcp-tunnel \
  --version 2.1.0 \
  -n mcp-tunnel \
  -f values.yaml
```

The agency's file should list only the merged glossary route, alongside every other setting the release needs.